**How does a memory store keep track of past states?**

When a memory (one text document in a Claude Managed Agents memory store) changes, a fixed record of that change is kept. One snapshot is written per mutation, and the snapshot is immutable. A developer who needs to review what happened to stored memory, or to return to an earlier state, works from these records. Claude Managed Agents, which is in beta, calls them memory versions, and their IDs carry the prefix `memver_`, which sets them apart from the `mem_` IDs of the memories themselves.